After a week of having Claude compare hotel rates on booking sites, Luis, a travel coordinator on a Claude Team plan, notices that his usage has climbed faster than it did when he only drafted emails with Claude. He has been using the browser in the desktop app's side panel and wonders whether moving to the Chrome extension would bring him back to chat-level usage.

It wouldn't. Web tasks consume more usage than regular chats with either option: Claude's built-in browser, which runs in the Claude desktop app, or Claude in Chrome, the extension that works on pages already open in Chrome. Luis can choose between the two on other grounds, such as which accounts he needs and whether the extension is installed, and expect browsing work in either to use more than an ordinary conversation.